**What's in `event_ids` on a `requires_action` idle, and do I have to do something with it? My tool for that call is halfway through.**

You can ignore that idle event. In a Claude Managed Agents (beta) session with async tools, where you answer each call when its own event arrives, `event_ids` holds the ID of the call's event:

```text
agent.custom_tool_use      E1, deploy
session.status_idle        requires_action, event_ids: [E1]
```

The session went idle because nothing else was running while your tool worked. You started `E1` on its `agent.custom_tool_use` event, so let it finish and send `user.custom_tool_result`. A later idle event can list `E1` again. Track the IDs that you've started so that each call runs only once.